Some values in a Zoom Contact Center integration are runtime-only and do not appear among the standard `.env` keys. The Zoom plugin's contact-center skill, in Anthropic's knowledge-work-plugins GitHub repository, names two kinds. One is the set of contact/session IDs that Contact Center runtime APIs issue. The other is the access token, which goes by the name `ZOOM_ACCESS_TOKEN`.